After switching Claude Science to run code straight on her Windows desktop, a genomics technician named Hana finds that an analysis depending on Conda packages no longer works.

This is a limit of **Run directly on this PC**, the Claude desktop app setting that runs Claude Science code on Windows outside the default virtual machine. Conda packages and Claude Science's built-in R don't work in that mode yet. To use them, Hana turns the setting off. If her PC couldn't run the virtual machine, she would connect another machine instead.

Other tools are uncertain in direct mode on Windows. Git and Node.js scripts may not work. The same goes for programs that need a license server and programs installed in her user folder, so a licensed tool or a per-user install is a likely suspect when something else fails.